A tool call in a Claude Managed Agents session may pause for the developer's approval, and code that drives the session should be ready to answer it. Such a pause can happen when the agent was created with this line on its `agent_toolset_20260401` entry:

```json
"default_config": {"permission_policy": {"type": "auto"}}
```

The nesting runs from `default_config` to `permission_policy` to `type`. Under the `managed-agents-2026-04-01` beta, this setting is called the `auto` permission policy.